**Q: Odd one: my MCP client's redirect URIs register fine on one authorization server, yet another server that does OpenID Connect is pickier about them. Is it allowed to be?**

Yes. When an authorization server supports both OpenID Connect (OIDC) and Dynamic Client Registration, it may enforce additional constraints on redirect URIs based on the `application_type` parameter. That parameter is defined in OpenID Connect Dynamic Client Registration 1.0, and the Model Context Protocol (MCP) specification, revision `2026-07-28`, accounts for this behavior.

Check which `application_type` your client sends. MCP clients MUST specify an appropriate value during Dynamic Client Registration, and an omitted value defaults to `"web"` under OIDC. Dynamic Client Registration itself is deprecated as of protocol version `2026-07-28`, and new implementations should use Client ID Metadata Documents.